**All I have is a Console Admin API key, and I only want to see when chats get created, not what's in them. Do I need another key for the Claude Compliance API?**

Probably not. If the Activity Feed is all you need, point the Admin API key at `GET /v1/compliance/activities` and pass an activity-type string such as `claude_chat_created` in the `activity_types[]` filter. The key carries the feed's scope, `read:compliance_activities`, only if it was created while the Compliance API was enabled for the organization. Reading user data such as chats, messages, or files is a different job: use a Compliance Access Key created in claude.ai with `read:compliance_user_data` selected. A standalone Claude Console organization, one with no parent organization, cannot create that key.